About 400 ASCII characters, imperative first, is the guideline in Anthropic Sandbox Runtime (srt) for the text explaining a blocked SSH destination. The limit comes from OpenSSH, which truncates the message and escapes non-ASCII. On port 22 the explanation is also sent in-band: a client going through a SOCKS ProxyCommand without authentication (BSD `nc -X 5` is one) gets a pre-key-exchange SSH disconnect carrying it as the description, which OpenSSH prints verbatim. The text is the value configured in `network.deniedDomainReasons`.